# Telling subagents apart when they start

A hook that watches subagents start in Claude Code can answer two questions from its JSON input. Which kind of agent is this? That name, such as `Explore`, is in `agent_type`, and it is the value matchers compare against. Which individual subagent is this? Its unique identifier, such as `agent-abc123`, is in `agent_id`. Both fields are delivered to `SubagentStart` hooks alongside the input fields that every hook event shares.